**Q: `<data>` or `<sales_records>`? Does Claude care which name I pick?**

Prefer `<sales_records>`. Both names are allowed, because XML tags in a Claude prompt can carry any custom name you create, but more specific names generally work better than generic ones. A tag called `data` marks the edges of a block while saying little about its content. A tag called `sales_records` marks the same edges and also describes what is inside. The same thinking gives you `athlete_information` for a person's height, weight, goal and dietary restrictions in a meal plan prompt, or `my_code` for code that you want debugged. Treat this as a general tendency, not a strict requirement.